Old credentials saved on a laptop will not start working again when their owner is invited back to a Claude Platform organization. If those credentials are personal API keys, they were archived at the moment the user was removed from the organization. Claude Platform does not restore archived keys on re-invitation, so creating new personal keys is the way for that user to regain key-based access.